**Q: I heard Prosper Global's feedback analysis dropped from about a week to about an hour with Claude. True?**

That matches what the team reported. Members of CARM, Prosper Global's Community Accountability Reporting Mechanism, said that in pilot testing with Claude, feedback analysis that used to take up to a week took about an hour. They gave a second figure as well: a report that took 8 hours to produce took 30 minutes. Both numbers are the CARM team members' own reports, published in a Claude for Nonprofits case study, and they come from a period when CARM's use of Claude was still in testing and not a fully integrated production system.